A product manager at an appliance maker is planning a help desk assistant. It must consult thick product manuals on every ticket and also handle a heavy stream of customers, and he wonders whether one model setup can do both.

Anthropic named this kind of workload in March 2025, when it introduced cache-aware Input Tokens Per Minute (ITPM) limits. Under those limits, tokens read from the prompt cache no longer counted against the ITPM limit for Claude 3.7 Sonnet on the Anthropic API. Anthropic said this made Claude 3.7 Sonnet particularly powerful for applications that benefit from extensive context while requiring high throughput. It gave three examples: document analysis platforms that keep large knowledge bases in context, coding assistants that reference extensive codebases, and customer support systems that use detailed product documentation. His plan matches the third.